Effort levers on the Claude API do not all move latency in the same direction. Reducing `output_config.effort`, the parameter for thinking and tool-call depth on models that expose it, makes responses faster as well as cheaper. The retry lever works against speed. When every task first runs at a low setting and failures are repeated at a higher one, wall-clock time doubles for each task that fails its first try, and that delay has to be priced in.